Linking a Claude Console organization to an eligible Claude Max, Ultra, or Team plan sets a floor on its usage tier. The organization moves up to at least the Start tier. If the monthly API credits it receives are over $200 USD, the floor is the Build tier instead. Claiming the credits has no other effect on the tier, and the included credits are not counted toward advancing to a higher one.